**Minimal Python example of a two-turn Claude message thread, plain `messages.create`, no helper?**

Message threads are in beta on the Claude API. Turn 1 sends the whole conversation and creates the thread. Turn 2 repeats `model`, `max_tokens` and `betas`, drops `system` and `tools`, and sends just the new message, pointing at the first response's `id`.

```python
client = anthropic.Anthropic()

first = client.beta.messages.create(
    model="claude-opus-5-6",
    max_tokens=1024,
    system="You answer questions about train tickets.",
    messages=[{"role": "user", "content": "I need help with a booking."}],
    thread={"type": "create"},
    betas=["message-threads-2026-08-12"],
)

second = client.beta.messages.create(
    model="claude-opus-5-6",
    max_tokens=1024,
    messages=[{"role": "user", "content": "Can I change my seat?"}],
    thread={"type": "continue", "previous_message_id": first.id},
    betas=["message-threads-2026-08-12"],
)
```

The server still applies the system prompt on turn 2, because the thread kept it from the create request. A third turn would use `second.id` as its `previous_message_id`.